The `path` argument in the Ruby pattern for saving a Claude Files API download is a value for the developer to decide. It should not be taken from the file's own name. With the Anthropic Ruby SDK (1.64.0 or later, no beta header), the destination is set in code and then passed to `File.binwrite` along with the data from `client.files.download`.

```ruby
path = "summary.pdf"
File.binwrite(path, client.files.download(file_id).read)
```

`file_id` is the ID of the file that Claude generated.